A museum's cataloguing tool sends a dozen scans in a single request, some of them inside tool results. The request fails for oversized images, and the archivist's developer needs to know which ones to shrink.

In the Claude Messages API, the `image_dimensions_too_large` error details (`ImageDimensionsTooLargeErrorDetails`) include `paths`, an array of strings. It gives the position of every image over the limit, in the order they were sent, with nested blocks included. A path such as `messages.0.content.1` points to an image block in a message's content, while `messages.0.content.1.content.0` is the form for an image in a `tool_result` block. Since every offending image is listed, the developer can walk through `paths`, find each scan at its position, and resize all of them before sending the request again.